# Decision guide: where should an @Claude skill or plugin go?

Anthropic's claude-tag-troubleshoot plugin documents, in its `config-guide` skill, how skills and plugins reach @Claude. The options are the org-level agent, a workspace agent scope (an overlay for every channel in one Slack workspace), a channel agent scope (an overlay for one channel), or an identity profile bound to a scope.

**Should it be available everywhere?** Add it to the org-level agent. Every organization has exactly one, and it is what a bare `@Claude` mention resolves to when no narrower agent scope matches. Child agent scopes inherit its skills and plugins automatically, so nothing needs repeating on each workspace or channel.

**Is an identity profile the preferred home?** Adding the skill or plugin to an identity profile bound at org scope is the other route to organization-wide reach. Identity profiles are resolved separately from the other fields, as an additive union: every profile bound to any scope in the chain applies. Binding a profile to a channel agent scope does not displace one bound at org scope, since both are in that channel's chain.

**Should only some channels gain it?** Add it to the relevant workspace or channel agent scope. Skills and plugins are inherited as a union, so a scope's additions join whatever its parents already provide.

**Might some channel need to go without it?** Consider this before choosing a high level. Under union, an agent scope can add skills or plugins but cannot remove a parent's, so an item on the org-level agent stays present in every scope below it.